**Newbie question: the model declined partway through. Can some other model finish the job?**

It can. Under Resumable Messages (beta, header `resumption-2026-10-08`) on the Claude API, fallback lets another model take over a turn that was refused.

Two cautions apply. First, a fallback credit token is a different thing from a resumption token: it comes from a request without Resumable Messages. If a request has a fallback credit token and no resumption token, the API returns a 400 error with `resumption_token_required`, and the fix is to send that retry without `resumption` too.

Second, if you have no usable token and instead ask Claude to continue with a new `user` message after a refusal, don't run the pending tool calls. Send error results as their `tool_result` blocks.